**I stream responses from Claude Sonnet 5.6. Will the thinking summary tell users what's going on while the model is still reasoning?**

Not while it reasons. The Claude Messages API can show thinking summaries in a stream; these are the readable versions of Claude's reasoning that you request with `"display": "summarized"` in the `thinking` parameter. On Claude Sonnet 5.6 and Claude Opus 5.6, however, the summary arrives only once the reasoning has finished, so it can't act as a live indicator during that wait.

For something to display during the thinking itself, use thinking titles. That feature is meant for showing a short status line while Claude thinks.